Late on a Friday, Marta found a staging server whose AWS profile had far broader permissions than intended. She removed the server from Claude Desktop's `sshHostAllowlist` and wondered whether the Claude Code engine a colleague had started there that morning was now cut off.

She shouldn't assume so. Three keys keep new Claude Desktop SSH sessions on Amazon Bedrock away from a host's AWS profile: `sshHostAllowlist`, `claudeCodeProcessWrapperEnabled` and `inferenceBedrockAwsDir`. They govern new sessions and can't be relied on to end an engine that is already running. To shut that one down, Marta stops its processes on the host and revokes its credentials in AWS.

She also checks how the keys reach devices. They should be delivered where users can't change them, so nobody can put the server back on the list.